# Code review: a `managed-settings.json` change for Claude Desktop

**Change description:** "Blocks all Claude use on laptops and sends everyone to the dev VM." The users sign in to Claude Desktop with a Claude account.

```json
{
  "disableDesktopLocalSessions": true,
  "sshConfigs": [
    {
      "id": "shared-dev-vm",
      "name": "Shared Dev VM",
      "sshHost": "dev.example.com"
    }
  ],
  "sshHostAllowlist": ["dev.example.com"]
}
```

**Comment 1: the key combination is right.** This file turns off Desktop's local sessions, which run Claude Code on the user's computer (the key needs Desktop v1.37937.0 or later). It also adds one saved SSH connection and restricts Desktop's SSH sessions to that connection's host.

**Comment 2: the description overstates it.** `disableDesktopLocalSessions` doesn't prevent anyone from running the Claude Code CLI on their laptop. Cowork sessions and Cowork scheduled tasks fall outside the key, and so do cloud sessions. If cloud sessions should be off too, that is the **Cloud sessions** setting under Admin console controls. Please reword.

**Comment 3: add a verification step.** After deployment, restart Desktop on a test computer and open the environment selector in the **Code** tab. That computer should be grayed out or not listed. Should we ever change `sshHostAllowlist` to `[]` to turn SSH sessions off, the sign to look for is a selector with no saved connection and no **Add SSH connection**.

**Comment 4: note the failure checks.** If a key shows no effect, first check where it was placed; a computer with Claude Code's mobile device management (MDM) policy should get the keys in that policy. For the file itself, verify that it is valid JSON and readable by each user's account.